A model that picks up a refused Claude API request keeps the same `service_tier`, and context editing and compaction stay in effect. It gets no reads from the prompt cache of the model that refused, since a cache is tied to a single model. Preserved thinking blocks that are unreadable to it play no part in its answer. If a summary is what gets declined, no other model is tried. All of this describes requests that send `fallbacks` under the server-side fallback beta.